Producers at a community radio network have a chat command, "scrap," that is meant to throw away a bulk job of show-note drafts. The developer wired it to a single removal call, but producers mostly use it while the job is still running.

These jobs are message batches, groups of Messages requests that Claude Platform's Message Batches API processes asynchronously. A batch that is in progress cannot be deleted directly. It has to be canceled first, and only then removed:

```
DELETE /v1/messages/batches/{batch_id}
```

So "scrap" needs three steps for a running job. It cancels the batch, polls the batch's status until processing has ended, and then sends the delete request with that batch's ID in the path. The wait is there because cancellation might not take effect immediately. For a batch that has already finished processing, the command can skip straight to the delete.